**Sealed Safety Data and its deletion schedule on Google Cloud Storage**

Sealed Safety Data is the workspace data that customer-owned storage in Enterprise Frontier Safeguards (EFS, beta) keeps in a bucket in your own cloud account. In a Google Cloud Storage bucket, each object of this data is removed in two stages. It is deleted after it is 28 days old, and it is permanently removed at least a day after that. The bucket's own lifecycle rules carry out both stages.